Archive a Dream on the Claude API is called with a POST whose body is empty, signaled by `Content-Length: 0`. It hides a `completed`, `failed`, or `canceled` dream, an asynchronous job that reorganizes a memory store, from the default list, and it can't be undone. The Dreams API is in research preview. In curl:

```bash
curl https://api.anthropic.com/v1/dreams/$DREAM_ID/archive \
    -X POST \
    -H 'Content-Length: 0' \
    -H 'anthropic-version: 2026-10-21' \
    -H 'anthropic-beta: dreaming-2026-04-21' \
    -H "Authorization: Bearer $ANTHROPIC_API_KEY"
```